An edit near the end of a prompt does not always wipe out prompt caching on the Claude Messages API: a `cache_control` breakpoint placed earlier may still be read from the cache. In that uncommon case the damage is small, although correcting the edit remains worthwhile. Cache diagnostics, comparing against the response given in `previous_message_id`, shows the situation as a high `usage.cache_read_input_tokens` accompanied by a `cache_miss_reason` whose `type` ends in `_changed`.